**Two kinds of API key on Claude Platform**

Claude Platform divides its API keys by job. A Developer API key works with the APIs that call Claude, among them Messages, Files and Managed Agents. An Admin API key works with the APIs that manage an organization and report on it, such as the Admin API and the Compliance API. Holding an Admin API key gives a program no way to send Claude a message, because this kind of key can't call Claude.

The naming in the Claude Console can hide the distinction. The Console labels a Developer API key simply "API key" and lists those keys on its **API keys** page. Console Admin API keys are created elsewhere, on the Admin keys page at `platform.claude.com/keys/admin-keys`.

Admin API keys are one of two forms of administrative credential; the other is an admin token. A program that holds either one manages the organization, and what it can do depends on which credential it has. The work falls into three areas:

- managing members, invites and workspaces, through the Admin API
- reading activity records, through the Compliance API
- reporting usage and cost, through the Usage and Cost Analytics API

In a Claude Console organization, the token form is an access token with the `org:admin` scope. It is short-lived and acts as a person or as a service account, which suits someone working at a terminal or an automated job on a platform that has an identity provider. It shares the key's limit: a token whose only scope is `org:admin` can't call Claude.